One step in operating a Docker Compose host for Claude Platform MCP tunnels (research preview) never stays done: supplying the tunnel token. Every fresh shell needs it again, and so does a host that has rebooted. The compose file expects the value in the host environment and has nothing to fall back on, so the variable to export each time is `TUNNEL_TOKEN`. On a host installed with programmatic access, where the setup component authenticates through Workload Identity Federation, the commands are:

```bash
export TUNNEL_TOKEN=$(sudo cat data/tunnel-token)
docker compose up -d
```